With AWS credentials in hand, reading a telemetry destination (an organization's OTLP/HTTP export endpoint, ID `tdst_...`) means signing the request through curl's `--aws-sigv4` option, using the string `aws:amz:$AWS_REGION:aws-external-anthropic`:

```bash
curl https://aws-external-anthropic.$AWS_REGION.api.aws/v1/organizations/telemetry_destinations/$DESTINATION_ID \
    -H 'anthropic-version: 2026-10-21' \
    --aws-sigv4 "aws:amz:$AWS_REGION:aws-external-anthropic" \
    --user "$AWS_ACCESS_KEY_ID:$AWS_SECRET_ACCESS_KEY" \
    -H "x-amz-security-token: $AWS_SESSION_TOKEN" \
    -H "anthropic-workspace-id: $ANTHROPIC_AWS_WORKSPACE_ID"
```

The region appears in both the host and the signing string, and an `anthropic-workspace-id` header is included. This is the Claude Platform on AWS form of Retrieve a Telemetry Destination.